**Q: `client.messages.parse()` occasionally throws `pydantic.ValidationError` and the message doesn't say why generation stopped. What might be going on?**

One possible cause is `schema_enforcement_failed`, the stop reason that Claude models later than Claude 5.5 can return when structured output doesn't match your schema. If the JSON is cut short in that case, `client.messages.parse()` in the Claude Python SDK raises `pydantic.ValidationError`. The TypeScript SDK raises `AnthropicError`. A stream helper with an output format raises the same error in each language.

The error doesn't name the stop reason, which fits what you're seeing. You have two ways to handle it. Catch the error around the helper call, or switch to `client.messages.create()` and inspect `stop_reason` yourself, parsing the JSON only when it equals `end_turn`.